**One variable and a gcloud token to read review notices**

Retrieving Anthropic's compliance review notices through Google Cloud (Anthropic managed) takes one environment variable, `ANTHROPIC_GOOGLE_CLOUD_PROJECT`, and an access token printed by gcloud. The project goes into the URL beside the location `global`, the token goes into a bearer header, and a second header sets the API version to `2026-10-21`. Put together, they call the beta List Review Notices endpoint:

```bash
curl https://claude.googleapis.com/v1/projects/$ANTHROPIC_GOOGLE_CLOUD_PROJECT/locations/global/claudeOrganization/invoke/v1/compliance/review/notices \
    -H 'anthropic-version: 2026-10-21' \
    -H "Authorization: Bearer $(gcloud auth application-default print-access-token)"
```